**Q: Our cleanup job marks a Slack workspace as deleted whenever the Claude Tag API answers `404`. Any risk there?**

Yes, it can mislabel live workspaces. The Claude Tag API (beta, for Claude Enterprise organizations only) returns an identical `404` for a channel or workspace that doesn't exist and for one that your organization doesn't own. Ownership lasts while an organization owner's connection of the workspace in claude.ai is active. For lookups that filter a list by Slack's IDs, a `404` has two meanings: the workspace isn't yours, or it's one of the Enterprise Grid workspaces that aren't set up, with no settings record in Claude Tag. Neither meaning shows deletion, so check ownership and Grid setup before changing your records.